Ingrid is writing a Rust worker that runs on her company's own machines and asks Anthropic's API for something to do. Her first draft assumes that every request hands back a job, and the types do not line up.

The call she needs in the Anthropic Rust SDK is the beta method `client.beta().environments().work().poll(WorkPollParams)`. It sends `GET /v1/environments/{environment_id}/work/poll`, and awaiting it returns `Option<BetaSelfHostedWork>`, not a bare `BetaSelfHostedWork`. A `BetaSelfHostedWork` is a self-hosted work item, and the `Option` means the result can be `None`. Her worker must handle both cases:

```rust
fn handle(polled: Option<BetaSelfHostedWork>) {
    match polled {
        Some(work) => { /* process the work item */ }
        None => { /* poll returned no work item */ }
    }
}
```

Unwrapping the value without a check would panic whenever it is `None`.